**Q: How do I take down a plugin that's already published in Anthropic's directory? And will it disappear right away?**

Open the plugin from **Submissions** in the developer portal at claude.ai/directory/manage, open the menu in the page header, and select **Delist plugin**. That asks the directory to stop listing the plugin.

Don't expect it to vanish everywhere at once, because the change can take time to reach every Claude app. While the request is pending, the menu shows **Delist requested**. Consider your existing users before you act: people who already installed the plugin stop getting updates, and their copy may be removed.